Claude Platform on AWS fits a developer who wants two things at once: AWS-native access control and billing (AWS IAM and AWS Marketplace), and full parity with Anthropic's first-party Claude API, apart from some per-feature exceptions. Amazon Bedrock fits a developer whose priority is Bedrock's own ecosystem. Both offerings exist together, and picking one is a matter of matching it to the requirement rather than of one superseding the other.